The `send` helper inside the TypeScript reference custom tool loop for Claude Managed Agents (beta) retries event sends that fail. It waits 10 seconds between attempts for 5xx, 408, 409 and 429 errors, throws on 401 and 403, and drops a send refused with any other status below 500. The basic streaming loop has no such helper and stops on a failed send. This is the helper's error branch:

```typescript
const status = error.status ?? 500;
if (status === 401 || status === 403) throw error;
if (status < 500 && ![408, 409, 429].includes(status)) {
  console.log(`Send refused, so dropping it: ${error}`);
  return;
}
await sleep(10_000, undefined, { signal });
```